**Q: How does my web app find out that another participant has begun presenting, or finished, in a Zoom Video SDK session?**

Listen on the client for the `active-share-change` event. In the Zoom Video SDK for Web, as the Zoom plugin's screen-share guide shows, this event fires when someone starts or stops sharing. Its payload has two fields you need: `state`, which is `'Active'` or `'Inactive'`, and `userId`, the ID of the person sharing.

```javascript
client.on('active-share-change', async (payload) => {
  const { state, userId } = payload;

  if (state === 'Active') {
    // Someone started sharing - render it
  } else if (state === 'Inactive') {
    // Sharing stopped
  }
});
```

Both ways of displaying a received share, canvas-based and VideoPlayer-based, are driven from this handler and pass that `userId` to their rendering call.